**`modelPicker` in Claude Code**

`modelPicker` is a Claude Code setting that defines which models the `/model` picker offers. Rows appear in the order you write them and carry labels you choose, which lets the picker list the models your organization actually runs. Your list can either follow the built-in lineup or take its place. The setting requires Claude Code v2.1.242 or later. It is unset by default, and in that state the picker shows the built-in lineup.